A Message Batch, a group of Messages requests processed asynchronously by the Message Batches API, might need as long as 24 hours, although many batches finish earlier. How long it actually takes depends on the size of the batch, current demand, and the developer's request volume. Completion is not assured: a batch can expire if it has not finished within 24 hours.